**What an openshell-policy proof shows**

A proof in the openshell-policy design (anthropics/claude-quickstarts) establishes that a sandbox's policy stays inside a boundary, the signed ceiling for that kind of Claude Managed Agents agent. It says nothing about how the allowed requests are used. Query strings, headers and bodies fall outside it. So does everything after a WebSocket upgrade, since NVIDIA OpenShell then relays bytes without inspecting them and logs no further decisions.